Priya leads a backend team at a logistics company. She spends much of her week moving between API definitions and the documentation that explains them, and she would rather handle both by describing what she wants in ordinary sentences while she works in Claude.

Swagger, listed in the Claude marketplace on claude.com, addresses this. Its tagline is "Build, govern, and document APIs," and its listing says it lets users work with their APIs and documentation through natural conversation. Priya needs both halves of that description, since her work involves the APIs themselves as well as the documentation written about them.

To find it, she opens the Swagger listing at https://claude.com/marketplace/plugins/swagger. The page offers an "Add to Claude" option, which opens in a new tab.